When a device on the Kobiton mobile testing platform is already reserved, a user can describe an intent in natural language and have the device driven toward it. The work proceeds as an observe-decide-act loop, inside an automation Appium session that is opened directly against Kobiton's WebDriver hub. In the Claude marketplace's Testing plugin, this is the job of the drive-automation-session skill.